A remote session, in the Compliance API, is a single conversation with Claude that runs in the cloud instead of on a user's machine. The term covers Cowork sessions begun on claude.ai web or mobile, which carry the `product_surface` value `cowork_remote`, and Claude Tag sessions begun in Slack, which carry `claude_tag`. Anthropic-managed environments run these sessions, with the exception that a Claude Tag session can run on a self-hosted runner pool. The session endpoints are available only to Claude Enterprise organizations, and coverage of some products is in beta.